Bank connections in Claude outlast the subscription. They remain in place until the user unlinks them, even after a Pro, Max, or Ultra plan has ended. The feature that uses those links, Personal Finance, is no longer accessible after the paid plan is over. For someone leaving for good, the order matters: unlink the banks first, while the paid plan is still running.